**`effortLevel`**

`effortLevel` is a Claude Code setting that sets a default effort level. The default applies to models that have no saved level of their own. Its scope is `Any file`, covering user, project, local, and managed settings. A different key, `maxEffortLevel`, caps the effort level for every model or per model, on every provider.